A game studio runs an agent that triages player bug reports and keeps running notes on known issues. During a deploy, someone force-killed the process mid-job. The next job fails, and the log says `something already exists at the memory store's path`.

The studio uses Claude Managed Agents (beta) with a self-hosted sandbox. There the SDK's `EnvironmentWorker` downloads each attached memory store into a directory at `/mnt/memory/<store-name>/` and syncs changes back. The log line means that a killed worker left its directory behind.

Removing the directory named in the log clears the problem. That removal has a cost: any edits in the directory that had not yet synced to the store are lost. For future deploys, the studio can stop a container with a signal that the entrypoint turns into cancellation instead of a kill, so the worker's final upload still runs.